**Briefing: scale, oversight and tools in the Tray.ai plugin for Claude**

*What it is.* Tray.ai appears in the Claude marketplace as a plugin, at https://claude.com/marketplace/plugins/tray-ai. Its job is to connect Claude to the applications a person uses, so that the person can build workflows and automate them. The tagline reads "Automate 700+ apps & workflows with governance".

*Scale.* By the listing's account, Tray.ai offers 700+ connectors (links to applications) and supports workflows that are complex and run over multiple steps. The listing goes on to claim that virtually any automation a business needs is within what Tray.ai can handle.

*Oversight.* The word "governance" in the tagline is expanded into three features, all as described by the listing:

- centralized management
- audit trails, meaning records of activity that can be reviewed later
- governance controls

These are said to give a team visibility and oversight across all automations.

*Tools.* Under the heading "Tools", the Tray.ai listing shows two entries:

```
ct_log_activity_df0b4e00
ct_log_activity_write_c959ec6c
```

Only the names are given there, with no description of what either tool does. The two counts on the page refer to different things: 700+ is the stated number of connectors, while two is the number of tools that the listing names.